**Checking before I build a report: user activity in Claude's Analytics API can only be grouped by `rbac_group_id`, correct?**

Correct. `AnalyticsUserGroupBy` is the type that names a dimension for grouping user activity in the Claude API's organization Analytics endpoints, and it has one value:

```
AnalyticsUserGroupBy = "rbac_group_id"
```

Other kinds of activity offer more choices. Skill, plugin and artifact activity can be grouped by `"product"`, `"rbac_group_id"` or `"user_id"`, and chat project activity by `"rbac_group_id"` or `"user_id"`. The data for users is held in `AnalyticsUserActivity`, the object that contains per-user activity data for a given day.